An owner who receives a CSV of social posts should know two things before importing it: whether anything is live yet, and whether any row borrows an image from another channel. Ray Okonkwo, who runs a made-up HVAC business, is told both. No post goes out until he imports the file and hits schedule, and his Jul 8 Facebook post carries the Instagram picture cropped to 1200×630. The handoff comes from the Okonkwo Mechanical worked example for social-content-engine, a skill in Anthropic's small-business plugin in the knowledge-work-plugins repository.